The launch-watcher agent in Anthropic's claude-for-legal product-legal plugin is told to check every ticket it pulls from the launch tracker with a lightweight version of `is-this-a-problem`, the plugin's quick triage. That check is applied to the ticket's title and description. A ticket is kept only if it matches a "usually requires work" or "usually blocks" pattern in the company's risk calibration table, or if it mentions one of the agent's trigger keywords. The filtered list is then posted to the channel.